**Q: My understanding is that every MCP client has to call `server/discover` before doing anything, and that servers can skip it if they like. Is that right?**

You have the obligations reversed. Under MCP (Model Context Protocol) version 2026-07-28, the requirement sits on the server: every server MUST implement `server/discover`, the request through which it advertises its versions and capabilities. For clients the call is optional. They MAY send it, and nothing forces them to, because the protocol version can also be negotiated inline through the `_meta` object attached to each request. If you write a server, implement the method. If you write a client, you can use it or rely on per-request `_meta`.